**If Claude stores a connector's response in a file, is the full response always copied into the remote session transcript too?**

Not always. In some Claude Enterprise organizations, a connector result can be saved to a file. The `tool_result` block that the Compliance API returns then holds the file's path and a short preview. It ends with one or more entries, and each entry is the line `[Text from file <path>]` followed by saved text. Read all of them, because there can be several.

Those entries can be missing, for instance when the result was too long to show in the conversation. Entries that are present are truncated to 10,000 bytes by default unless you pass `tool_result_max_bytes=-1`. Local session transcripts don't carry these entries.